**Background time limit values in unattended Claude Code sessions**

The background time limit in an unattended Claude Code session (such as a `-p` run, Agent SDK application, CI job, or cloud session) counts from the moment a Bash or PowerShell command enters the background.

- Started in the background: 30 minutes, or the `timeout` Claude passes with `run_in_background`, at most 2 hours.
- Moved there at its foreground timeout: 30 minutes from the move. If Claude requested a `timeout` past the foreground ceiling, the unused part applies when longer, at most 2 hours.

Both defaults become 10 minutes in a `-p` run whose prompt is passed as text, not with `--input-format stream-json`.